**Q: What's on the DCF tab, top to bottom?**

The DCF (discounted cash flow) sheet laid out by the dcf-model skill in Anthropic's financial-services repository has six numbered sections:

1. Header, with the company name, ticker, date and case selector
2. Market Data
3. DCF Scenario Assumptions, with Bear, Base and Bull blocks
4. Historical & Projected Financials, from revenue down to NOPAT
5. Free Cash Flow Build, ending in unlevered free cash flow
6. Discounting & Valuation, ending in the implied price per share and upside or downside

The skill also places its sensitivity tables at the bottom of this same sheet, while the cost of capital calculation goes on a separate WACC sheet.